**Inline MCP servers in agent files and folder trust**

An agent file in Claude Code can declare a Model Context Protocol (MCP) server inline. Claude Code checks where the file came from: your project, for a file in its `.claude/agents/` directory, or an `--add-dir` directory. Until you trust that project or directory itself, Claude Code doesn't load the server at all. As a result, the server's `headersHelper`, the shell command that would generate its connection headers, never runs either.